**Changing both the application and the launcher to deliver files**

A team adding per-session inputs to self-hosted sandboxes in Claude Managed Agents (beta) edits two places, not one. If only the session-creating application changes, references sit in `metadata` and nothing copies the files, because Anthropic doesn't mount them. If only the spawn script or `--on-work` handler changes, it retrieves the session and has no references to read. The application must write them, and the launcher must fetch the session, read them and place the files. Together these halves make up file staging.